A compaction summary consumes tokens too, and if the limit is small enough, the summary alone can set off a further compaction. That risk is why the November 24, 2025 Claude Cookbook warns against very low trigger values for SDK-based compaction, the feature that swaps an agent's history for a summary. Its own 5,000-token example exists to show the mechanism, and real workflows call for testing several values. The setting in question is `context_token_threshold`, a key of `compaction_control` used with `tool_runner` in the Anthropic Python SDK (0.74.1+). Those running Opus 4.6 are directed to server-side compaction instead.